**Why a local edit may not show up in eval results**

Changing an agent's file on disk does nothing to a configuration stored on Claude Managed Agents' servers. In Anthropic's StockPilot workshop, that is why `uv run deploy starter` has to come between each change to `agents/starter/agent.py` and the next eval run. One agent escapes the requirement because it executes locally against the raw Messages API and serves only as a read-only reference. That one is the before-agent, evaluated with no deployment step:

```bash
uv run evals --agent before
```